A 400 from Claude Opus 5.6 or Claude Sonnet 5.6 on a request that connects to a remote MCP server may trace back to naming. Spaces, accented characters or anything else beyond ASCII letters, digits, hyphens and underscores can trigger it. The safe practice with the beta MCP connector is a brief name drawn from that character set, used for the server's `name` in `mcp_servers` and repeated in the toolset's `mcp_server_name`.